Systems administrator Ravi notices that searches touching the company wiki have started coming back slowly, and one returned an error about too many requests. He wants to know whether this means the app is capping how often it can be called.

The source-management skill in Anthropic's Enterprise Search plugin notes that MCP sources, the tools connected to the plugin through MCP servers, may have rate limits, and it describes how those limits typically show up. One sign is an HTTP 429 response. Another is an error message mentioning "rate limit", "too many requests" or "quota exceeded". A third is throttled or delayed responses. Ravi is seeing two of the three: the "too many requests" wording and the slowdown. The skill lists these signs under detection, ahead of its steps for handling a limited source gracefully.